When should a developer quit iterating on a Claude-powered app? Further rounds may no longer shift the eval score, or the budget set aside for the effort may be spent. Either condition is a natural place to end. The developer still decides how many rounds are run and when the work is over. This combination of two end conditions and user control describes the loop in eval hill-climbing, the fixed-eval improvement workflow started by `/claude-api hillclimb`.